Five, eight, nine, eleven and twelve are the sizes of the per-platform model lists for one Messages API feature. In that order, the counts belong to Microsoft Foundry (hosted on Azure), Amazon Bedrock, Claude Platform on AWS, Amazon Bedrock (bedrock-runtime), and finally both Claude Models on Google Cloud and Microsoft Foundry (hosted on Anthropic), which tie at twelve. The feature being counted is classifier refusals: responses with `stop_reason` set to `refusal`, returned when one of Claude's safety classifiers declines a request.